**JDK 17: system requirements for the Kotlin MCP client**

JDK 17 is the minimum Java Development Kit for the Kotlin client in the Model Context Protocol (MCP) "Build an MCP client" tutorial, and higher versions also qualify. The other stated requirement is an Anthropic API key for Claude. Two tools need to be installed before the project is created: `java`, which can be downloaded from the official Oracle JDK website, and `gradle`. This command verifies the Java installation:

```bash
java --version
```